**The three properties of a C# `BetaRunnableTool`**

`BetaRunnableTool` is the type that the Claude C# SDK's tool runner (beta) accepts as a tool. The tool runner is the SDK helper that executes tools when Claude calls them and manages the conversation. Each instance sets `Name`, then `Definition`, a `BetaTool` carrying its own `Name`, `Description` and `InputSchema`, and finally `Run`, the delegate invoked on a call.

```csharp
var doubleTool = new BetaRunnableTool
{
    Name = "double_number",
    Definition = new BetaTool
    {
        Name = "double_number",
        Description = "Multiply a number by two.",
        InputSchema = new InputSchema
        {
            Properties = new Dictionary<string, JsonElement>
            {
                ["n"] = JsonSerializer.SerializeToElement(new { type = "number" }),
            },
            Required = ["n"],
        },
    },
    Run = (toolUse, _) =>
        Task.FromResult<BetaToolResultBlockParamContent>($"{toolUse.Input["n"].GetDouble() * 2}"),
};
```